Expect interrupted text to be restarted when a backup model steps in for a refused Claude API request that was resuming a message. Expect no backup model whatsoever if the request resumes after the server timeout or after `max_tokens`. These two behaviors describe how the `fallbacks` field of the server-side fallback beta interacts with Resumable Messages.